Component and directive APIs for Vuetify 3/4, guides to installation and features, FAQs, release notes, guidance for upgrading from v3 to v4, and the headless Vuetify0 composables and components can all be queried live through a single server. Claude, Cursor, Grok and other Model Context Protocol (MCP) clients reach this content through Vuetify MCP, which its Claude marketplace listing calls the Vuetify ecosystem's official hosted MCP server.